**Q: If we delete our Claude Approvals policy files, does the review spending drop to zero?**

Not necessarily. Deleting the policy files, such as `.claude/approvals.yml`, or turning off Approvals stops the billed runs that a policy starts. Code Review then runs by its own settings, and those reviews are billed.

Whether the scope is a repository or your organization, follow this order:

1. Where GitHub requires approvals, turn on **Dismiss stale pull request approvals when new commits are pushed**.
2. Remove **Claude Approvals** from the required checks of each branch protection rule and ruleset.
3. Delete the policy files or turn Approvals off.
4. Dismiss Claude's approving reviews on open pull requests.

For one repository under an organization policy, also add `"!org:<repository>/**"` to the `paths` of each of that policy's rules.